A restaurant-group owner wants one document covering online ordering, a loyalty program, staff scheduling and inventory tracking. He describes it all as a single idea. The write-spec skill in Anthropic's product-management plugin instructs Claude to be opinionated about scope in cases like this, on the grounds that "It is better to have a tight, well-defined spec than an expansive vague one." If the user's idea is too big for one spec, the skill says to suggest breaking it into phases and to spec the first phase. So instead of a sprawling document touching four systems, the skill directs Claude to propose a phased breakdown and write the detailed requirements for phase one. The plugin installs with these commands:

```
claude plugin marketplace add anthropics/knowledge-work-plugins
claude plugin install product-management@knowledge-work-plugins
```